An administrator preparing a project for Claude Models on Google Cloud (Anthropic managed) grants IAM roles instead of creating API keys, and may also want to know whether a route is recorded in Data Access logs (off by default) or Admin Activity logs (always on). Roles, permissions, and audit log types are documented in one place for this purpose, although some organization-level routes aren't listed there. That place is the offering's IAM permissions reference: https://platform.claude.com/docs/en/api/claude-models-on-google-cloud-anthropic-managed-iam-permissions.